**Performance metrics in `/vendor-review`**

`/vendor-review`, a skill in the Operations plugin that Anthropic publishes in the anthropics/knowledge-work-plugins repository, judges how well a vendor performs on five metrics. They are SLA (service level agreement) compliance, support response times, uptime and reliability, feature delivery cadence, and customer satisfaction. The metrics form one part of the skill's evaluation framework, next to its cost analysis and risk assessment.